**Letting an authorization server act as the OAuth app**

A client secret, or client assertions from AWS, Google Cloud, or Kubernetes, can give a connector's authorization server a way to authenticate as the developer's Claude Console OAuth app. The server needs some such method whenever the app is a confidential client and the developer is building the beta **Continue with Claude** sign-up for a connector. The step to complete is setting up client authentication, extended so that the authorization server is accepted as well.